**`Press ← again to open agents` (Claude Code v2.1.218)**

`Press ← again to open agents` is a confirmation that Claude Code v2.1.218 added to the `←` shortcut for agent view, the research-preview screen for background sessions. It appeared when `←` was pressed within two seconds of a deletion that emptied the prompt, or of moving through prompt history. In an attached session the wording was `Press ← again to go back to agents`. The switch happened only on a second press at least a second later; previously it was immediate. A `←` inside pasted or scripted input also stopped triggering the switch.